**Q: My cell counter prints viability % right in its export, so for the instrument-data-to-allotrope skill that's raw data, isn't it?**

No. The skill, part of the bio-research plugin in Anthropic's anthropics/knowledge-work-plugins repository, lists viability % as a calculated field, meaning a derived value rather than a direct reading, when converting to Allotrope Simple Model (ASM). Its common calculated fields by instrument are:

- Cell counter: viability % and dilution-adjusted cell density values
- Spectrophotometer: concentration (from absorbance) and the 260/280 ratio
- Plate reader: concentrations from a standard curve and %CV
- Electrophoresis: DIN/RIN, region concentrations and average sizes
- qPCR: relative quantities and fold change

Such values go in `calculated-data-aggregate-document`, not in `measurement-document`.